**`transport` in `managedMcpServers`**

`transport` is a required field that tells Claude Desktop on 3P (third-party) how to connect for an entry in `managedMcpServers`. The value `http` appears in the in-app configuration window as **Streamable HTTP**, and `sse` appears as **SSE (legacy)**. A local command uses stdio. The policy-only option connects to nothing and sets a plugin server's tool policy. Bundled connectors set `server` in place of a transport.

```json
{ "name": "example", "transport": "http", "url": "https://mcp.example.com/mcp" }
```